**Q: My laptop is all I have with me this week, no iPhone. How do I keep developing the Claude features of an app that uses App Attest?**

Run the app in the Simulator and authenticate to the Claude API with an API key while you do. App Attest, the method that lets a genuine iOS or macOS app installation obtain a Claude access token without shipping a key, requires a physical device. The Simulator cannot perform it, and neither can hardware that lacks a Secure Enclave.

You can therefore keep building the features that call Claude with the API key, but testing the App Attest path of your iPhone app has to wait until you have a physical device again.